**Q: What does the planning prompt look like in the Claude Cookbook orchestrator-workers recipe?**

It is a Python string called `ORCHESTRATOR_PROMPT`, sent to the orchestrator, the LLM that divides the job among worker LLMs. It asks for 2-3 distinct approaches, inserts your request at `{task}`, and requests an `<analysis>` block plus a `<tasks>` block in which every `<task>` holds a `<type>` and a `<description>`:

```python
ORCHESTRATOR_PROMPT = """
Analyze this task and break it down into 2-3 distinct approaches:
Task: {task}
Return your response in this format:
<analysis>
Explain your understanding of the task and which variations would be valuable.
Focus on how each approach serves different aspects of the task.
</analysis>
<tasks>
<task>
<type>formal</type>
<description>Write a precise, technical version that emphasizes specifications</description>
</task>
<task>
<type>conversational</type>
<description>Write an engaging, friendly version that connects with readers</description>
</task>
</tasks>
"""
```

Pass it to `FlexibleOrchestrator` as `orchestrator_prompt`.